A per-key or per-team model list on an LLM gateway limits which models a token may call. If a gateway that uses `gateway_api_format: anthropic` enforces such a list, the IT team must add the ID of the model served for Claude for Outlook, such as `claude-opus-4-7` for Claude Opus 4.7. Outlook supports Claude Opus 4.7 or later and Claude Sonnet 5 or later, and users' tokens need permission to call the chosen model.